# The computer toolset in the Anthropic TypeScript SDK

A toolset is one entry in a request's `tools[]` array that stands for a whole family of tools. The computer toolset, `computer_toolset_20260801`, is such an entry: it gives the model desktop tools such as `screenshot`, `left_click` and `type`. The identifiers in the Anthropic TypeScript SDK call these individual tools *members*.

The SDK contains no desktop driver. You write one by subclassing `BetaAbstractComputerToolset20260801`, found among the SDK's beta helpers, and connecting it to a backend. The backend is whatever reaches your desktop, for example a VNC client, a remote-desktop API or xdotool.

```ts
import {
  BetaAbstractComputerToolset20260801,
  type BetaComputerToolsetOptions,
  type BetaToolsetCallContext,
} from '@anthropic-ai/sdk/helpers/beta/toolsets';
import type { BetaComputerLeftClickInput } from '@anthropic-ai/sdk/resources/beta';

export class MyDesktop extends BetaAbstractComputerToolset20260801 {
  protected backend: Backend; // your own type

  constructor(backend: Backend, options: BetaComputerToolsetOptions) {
    super(options);
    this.backend = backend;
  }

  protected override async left_click(ctx: BetaToolsetCallContext, input: BetaComputerLeftClickInput) {
    // this backend scales screenshot pixels to display pixels
    await this.backend.click(input.coordinate, input.text);
  }
}
```

Seventeen tools can be overridden: `key`, `hold_key`, `type`, `cursor_position`, `mouse_move`, `left_mouse_down`, `left_mouse_up`, `left_click`, `left_click_drag`, `right_click`, `middle_click`, `double_click`, `triple_click`, `scroll`, `wait`, `screenshot` and `zoom`. The method for `type` is named `type_`. The `input` argument holds what the model sent. Its type follows the pattern `BetaComputer<Tool>Input`, comes from `@anthropic-ai/sdk/resources/beta`, and carries a doc comment that is the tool's contract.

A driver implements only what its backend supports. Any tool left without an override goes to the API as `enabled: false`, so the class above enables `left_click` alone. A tool written as an arrow-function field is disabled in the same way: it compiles, but the SDK does not detect it. Tools therefore have to be written as methods.